An alert keeps firing for a bicycle-shop repair scheduler. The developer set it to flag any Claude Managed Agents turn that finishes without a final answer, and it trips whenever the agent needs the shop's own `find_open_slot` function.

This is normal behavior for a custom tool, which the application runs. In an OpenTelemetry trace, where each step is a span, the sequence looks like this:

1. The model asks to use the custom tool, and the `anthropic.session.turn` span ends with the stop reason `requires_action`.
2. The Anthropic SDK's session tool runner runs the tool, shown as `anthropic.custom_tool_use find_open_slot`.
3. The runner sends the result by calling `sessions.events.send`, which starts a new `anthropic.session.turn` span.

The alert should treat `requires_action` as a handoff to the application. The custom tool span appears only when SDK tracing is set up.